**Q: A colleague told me a lesson from `k12-lesson-plan-creation` can come with no student handout at all. Is she right?**

She is. In the skill's `lesson.json`, the `student_materials` document is included only when students hold a printed page, so a K-2 phonics or oral lesson may have none. A source-heavy lesson can go the other way and have `student_materials` plus a separate `source_packet`. Two teacher documents are the minimum. `lesson_plan` follows the section structure given in the subject file. `observation_template` holds the how-to-use notes, look-fors, misconceptions, the exit-ticket sort, and a `fill_table` (a grid for writing in) for student notes.